The Makefile on Sam's screen named the right region, yet every command ran against another one. Sam, a consultant who moves between client accounts, had exported a region in that terminal earlier in the day.

LEARNINGS.md in Anthropic's archived riv2025-long-horizon-coding-agent-demo repository explains the mechanism. A Makefile's `?=` operator sets a variable only if it is not already defined, and exported shell variables count as defined. So this shell line:

```bash
export AWS_REGION=<WRONG_REGION>
```

silently overrides this Makefile line:

```makefile
AWS_REGION ?= <TARGET_REGION>
```

All commands then run against the wrong region. The demo's Makefile made it worse with `export AWS_REGION` at the top, which re-exports the possibly wrong value into every subprocess. LEARNINGS.md calls the combination a "sticky" leak that is extremely hard to diagnose. Sam can run `unset AWS_REGION` before `make`.